A birdwatching app turns free-text sightings into JSON records using Claude Opus 5.6. Its schema was copied from another tool and marks the optional count field with `nullable`, and the Claude API answers with a 400.

Claude Opus 5.6 and Claude Sonnet 5.6 reject any structured-output or strict-tool schema containing a keyword that is not part of JSON Schema, and `nullable` is one such keyword. The schema has to be rewritten with JSON Schema keywords only.

A second failure looks different. If output from either model never matches its schema, the HTTP status is 200 and the response carries:

```json
{"stop_reason": "schema_enforcement_failed"}
```

The app should check `stop_reason` before saving a record. On Amazon Bedrock that same outcome arrives as a 400, so code deployed there handles it as an error instead.